**Closing the gap left by personal sign-ins on company devices**

An organization's defaults for skills from Model Context Protocol (MCP) servers don't reach a developer who signs in to Claude Code with an API key, a long-lived token, or a personal plan. On managed devices, the remedy is an MDM policy or managed settings file with two keys set to `true`. Ordinary resource reads from MCP servers keep working afterward. Skills from non-connector servers are switched off by `disableDirectMcpSkills`, while the connectors Claude Code fetches, tools and skills alike, are switched off by `disableClaudeAiConnectors`.